`/design-login`, `/install-github-app` and the MCP sign-in screens in Claude Code were changed in version 2.1.326 to match the `/login` screen. The first two, `/design-login` and `/install-github-app`, now mask the code that the user pastes. The Claude apps gateway sign-in screens changed in that release as well: the sign-in address is a link, and pressing `c` copies it.